Moda, a design plugin in the Claude marketplace, is not limited to slides, PDFs, and ads. It can also create websites and landing pages, and the user is able to both edit and publish them. The listing states this capability as "Websites and landing pages you can edit and publish," one of six groups of work that it names.